An engineer building a circuit-board layout reviewer puts Claude Opus 5.5 in the middle of a pipeline. One model triages each board first, and another may take over afterward. Which neighbors let the reasoning survive both handoffs?

Preserved thinking on Claude Platform answers this per pair of models. Coming in, Claude Opus 5.5 reads `thinking` blocks (a model's saved reasoning) from Claude Opus 5, from earlier Opus, Sonnet and Haiku models, and from Claude Sonnet 5.5 and Claude Haiku 5.5. It does not read Claude Fable or Claude Mythos blocks.

Going out, six other models read Claude Opus 5.5's blocks: Claude Fable 5.1, Claude Mythos 5.1, Claude Fable 5.2, Claude Mythos 5.2, Claude Opus 5.6 and Claude Sonnet 5.6. Any other successor gets a 200 with those blocks dropped as `model_binding_mismatch`.

These pairings hold on every platform that offers both models, Amazon Bedrock and Microsoft Foundry included.